**Can I keep thinking turned off, or keep my thinking token budget, after moving to Claude Opus 5.6?**

Neither setting survives the move. Thinking can't be disabled on Claude Opus 5.6, and the model rejects thinking budgets. What you edit in your Messages API requests depends on the model you are leaving:

* **Claude Opus 5, 4.8, 4.7, 4.6, 4.5, or 4.1, or Claude Sonnet 5:** Take out the `disabled` thinking type.
* **Claude Sonnet 5.5:** Take out the `between_tools` thinking type.
* **Claude Opus 4.6, 4.5, or 4.1:** Swap thinking budgets for an effort level.

For the effort level, `medium` is the place to start. Compare quality, cost, and latency across several levels on your own tasks.